**Engineering wants token counts for each claude.ai project rather than money. How much of my cost request has to change?**

Just the endpoint and the field you read. Send the parameters you already have, including the date range and group-by values such as `claude_project_id` or `tags.claude_project[cost_code]`, to the usage endpoint of the Usage and Cost Analytics API instead of requesting cost.

Each row that comes back carries `usage` where a cost row carries `cost`, so update any parsing code that looks for `cost`. In the C# and Go SDKs, those fields are `Usage` and `Cost`. The 31-day maximum range still applies. Breaking usage down by project or project tag is in beta, and only Claude Enterprise organizations with access to project tags can use it.